**My Claude Code session suddenly printed "AWS credentials expired or invalid" with a 401 at the end. What happened?**

Your AWS session token expired or was rejected. Claude Code shows this message when it receives a 401 from Claude Platform on AWS or from the Mantle endpoint, because a 401 is how those two providers report an expired security token. A typical version reads:

```text
AWS credentials expired or invalid · run /login and select "Claude Platform on AWS · refresh credentials", or run `aws sso login --profile myprofile` in another terminal · API Error: 401 ...
```

Refreshing the AWS credential and retrying is the usual remedy, unless the hint says credentials are managed by this environment. A 401 from Amazon Bedrock gets a different message, `AWS authentication failed`.